Before handing a new Claude Code access policy to a contract team, Rafael, an engineering manager at a mapping company, wants to check whether it was set up to open any GitHub code. His company has installed more than one GitHub App, so a plain yes or no is not enough.

The policy is a Claude Code agent proxy profile, a named and reusable bundle of access policy. Its creation appears in the Compliance API feed (GET `/v1/compliance/activities`) as a `ccr_agent_proxy_profile_created` activity. The optional `github_access` array in that activity describes the GitHub repository access that the profile grants.

The array holds one entry per GitHub App installation, and each entry names its installation with the numeric `github_installation_id`. Rafael therefore reads every entry to see the whole grant. An empty array means that the profile grants no GitHub access.